Editing an existing Zoom Rooms tag, or deleting it, means calling the Zoom Rooms API with that tag's ID in the path. The two requests below are relative to `https://api.zoom.us/v2` and differ only in their method:

```
PATCH  /rooms/tags/{tagId}
DELETE /rooms/tags/{tagId}
```

The endpoint inventory in the Zoom plugin for Claude, `rooms.md`, labels them "Edit Tag" and "Delete Tag", with the operation IDs `editZoomRoomTag` and `deleteZoomRoomTag`.